**Q: Sometimes next-steps gives me suggestions and sometimes, after a really brief reply, I get nothing at all. Is there a setting behind that?**

There is. The next-steps plugin, part of the anthropics/claude-plugins-community repository, has an option named `minAnswerChars` with a default of `80`. Its job is to skip suggestions after answers shorter than that value, so a very brief reply is not followed by the usual list of up to three next prompts. Because the option is a minimum, a lower value lets shorter answers get suggestions, and a higher value skips them after more answers. The plugin's other option is `suggestSkills`, which defaults to `true`.